**Could someone show me a complete MCP log message on the wire? Say my server can't reach its database.**

A Model Context Protocol (MCP) server reports that to the client with a `notifications/message` notification like this one:

```json
{
  "jsonrpc": "2.0",
  "method": "notifications/message",
  "params": {
    "level": "error",
    "logger": "database",
    "data": {
      "error": "Connection failed",
      "details": { "host": "localhost", "port": 5432 }
    }
  }
}
```

The severity is `"error"`, the logger that issued it is named `"database"`, and `data` is an object holding the error text `"Connection failed"` plus the host `localhost` and port `5432`. The `logger` field is optional, while `level` and `data` are required. This logging notification is deprecated as of MCP protocol version 2026-07-28.